The `custom_id` field appears on every entry in a Claude Message Batch's results, while the request that produced the entry does not. Retry code therefore uses the ID as a key into data that the application kept. In Python, with `entry` taken from the batch results and `prompts` a dictionary keyed by the same IDs, the lookup is one line.

```python
prompts = {"question-2": "What does a firewall do?"}
original = prompts[entry.custom_id]
```